Eight endpoints make up Claude Enterprise's Spend Limits API, divided evenly between two resources. Spend limits has four, under `/v1/organizations/spend_limits`, for reading each member's effective limit and period-to-date spend and for setting or clearing a per-user override. Spend limit increase requests has the other four, under `/v1/organizations/spend_limit_increase_requests`, for listing or reading members' requests for a higher limit and approving or denying them.